**A blank key variable no longer blocks other credentials in Ruby**

A valid token, profile, or set of workload identity federation variables could go unused in older Ruby SDK versions when the key variable existed with a blank value. That blank value hid every credential source ranked below it. The Ruby SDK release for Claude API version `2026-10-21` skips blank values as though the variable were never set, when `Anthropic::Client.new` is called without a credential. The two variables treated this way are `ANTHROPIC_API_KEY` and `ANTHROPIC_AUTH_TOKEN`.